A charter bus company halted an agent that kept reserving coaches through a partner's booking system with a stored login. Now a database restore is due, and the operations engineer reasons that with sandboxes switched off, not one more reservation can slip through.

That reasoning has a gap. On a self-hosted Claude Managed Agents server, unfinished turns can restart as soon as the servers start, along with their model calls and MCP calls. The restore undoes pauses made after the backup, and agents are paused again only after the servers are up, so there is a window in between.

If the agent must not use a vault credential even for a few minutes, revoke it at the service that issued it, here the booking partner, and do so before restoring the backup.